The side panel is one of the placements Claude offers for an MCP App, which is an interactive interface that appears within Claude's conversational flow. On web and desktop, the panel holds the app open next to the conversation, so a user can go on chatting with Claude and see the app change at the same time. Availability varies: some organizations and some conversations don't have the side panel, so a developer can't assume it will always be there.